**A coworker with no Claude account was happily DMing Claude in Slack, and now it asks her to connect one. What changed?**

She most likely reached the end of a limited allowance. A Slack workspace member who hasn't connected a Claude account can send Claude Tag one-to-one direct messages on the organization's usage balance for a limited time. Slack guests don't get this allowance. It ends at whichever of these comes first:

- 7 days from the person's first such DM, or from starting the daily briefs Claude Tag offers them
- $50 of usage, or your default limit for channels if that's lower
- 50 sessions

After that, Claude Tag asks the person to connect an account. Once connected, her one-to-one DMs bill to her own seat.